**The `device` resource in Zoom Phone scopes**

The `device` resource appears in four Zoom Phone granular OAuth scopes, according to the `granular-scopes.md` reference in the Zoom plugin of Anthropic's knowledge-work-plugins repository. `phone:write:device` belongs to Add a device, `phone:read:device` to Get device details, `phone:update:device` to Update a device and `phone:delete:device` to Delete a device. Each is listed with an `:admin` suffix and with a `:master` suffix.

```
phone:write:device:admin     phone:write:device:master
phone:read:device:admin      phone:read:device:master
phone:update:device:admin    phone:update:device:master
phone:delete:device:admin    phone:delete:device:master
```